Every Friday, Beatriz reads a hundred chatbot replies next to her answer key and ticks them off in a spreadsheet. She wants a program to do the marking and still tell her why a reply failed.

The end-to-end evaluation in the Claude Cookbook guide "Retrieval augmented generation" (July 2, 2024) shows a pattern she can copy. A judge model, Claude 3.5 Sonnet in the recorded run, compared each Generated Answer with a Correct Answer and returned XML. A `content` element held an `explanation` element and an `is_correct` element set to `true` or `false`:

```xml
<content>
<explanation>The Generated Answer is correct. ...</explanation>
<is_correct>true</is_correct>
</content>
```

Beatriz can count the `is_correct` values to compute accuracy and read the `explanation` text for the replies marked `false`.